The Intuit Accountant Suite listing in the Claude marketplace speaks to people who have no account with the product yet. It asks, "Don't have an Intuit Accountant Suite account?" and answers, "Create a free account to get started." The plugin itself is the one that brings client books and firm permissions into Claude.